Someone writing a helpdesk bot that opens support tickets has the ticket system's reply in hand and is unsure what to add to the conversation, and in which order, before asking the model to continue.

Each iteration of an agentic loop on the Claude API adds two messages to the history. The assistant's response goes first, with `response.content` as its content. A user message follows, holding the `tool_result` block or blocks that report the tool output. The next request sends the updated history and includes `tools` again.

With the Anthropic Python SDK, where `tool_results` is the list of `tool_result` blocks:

```python
messages.append({"role": "assistant", "content": response.content})
messages.append({"role": "user", "content": tool_results})

response = client.messages.create(
    model="claude-opus-5-6",
    max_tokens=1024,
    tools=tools,
    messages=messages,
)
```

The assistant message records the call that Claude made, so the history shows both the request for the ticket and its answer.